**Q: Customer messages sometimes start with a mention like `@maria`. Does the `ant` CLI treat that as ordinary text in a stdin body?**

No. In a stdin body, Anthropic's `ant` CLI treats a string that starts with `@` as an `@file` reference and replaces it with the contents of the file it names. Anyone who controls the text could write a path after the `@`, and `ant` would send that local file to the Claude API.

Escape a leading `@` in every string of a body that can hold text you don't control. In JSON, the escape is `\\@`:

```json
{"role": "user", "content": "\\@maria can you check this?"}
```

In YAML, write `\@`, either unquoted or in single quotes. Apply the escape while building the body, before `ant` receives it.